The Anthropic Software Directory Policy places continuing duties on developers of Software for Claude, such as MCP servers, Skill folders, plugins, and apps. Developers must agree to the Software Directory Terms, follow the design guidelines Anthropic publishes for Software, maintain their Software, and address issues within reasonable timeframes. After inclusion in a Directory, they must notify Anthropic of material changes to functionality, tool or capability descriptions, data practices, or connected endpoints. Material changes may be subject to re-review.